The `wait` tool is not held when Claude calls it together with another tool. In an async tool loop on the Claude Messages API, holding means leaving the wait call unanswered until a running tool call finishes or a time limit passes. For a response that contains `wait` plus a different tool call, the loop answers every call right away, since a hold would delay the other tool's first result.